**Q: Bad parts reached a customer and we can't put our hands on the contract. I figured ncr-writeup would fall back on some standard notification period. Does it?**

It does not. When containment places parts at a customer, the `ncr-writeup` skill in Claude for Manufacturing normally drafts an escape notification, the notice to that customer, against its contractual clock. If the customer's contractual terms are unavailable, the skill still writes the draft but leaves out a computed deadline, and it asks where the terms are recorded. Its instruction is "Do not guess a window." As with every escape notification from this skill, the draft is shown and then sent by a person, never unattended.